**The Zoom Cobrowse agent portal URL**

`https://us01-zcb.zoom.us/sdkapi/zcb/frame-templates/desk` is the address of the Zoom-hosted Cobrowse agent portal in the get-started guide of the partner-built Zoom plugin for Claude. The agent page loads it by setting an iframe's `src`, with the agent's JSON Web Token (JWT) supplied in the `access_token` query parameter. In the code below, `token` is that agent JWT.

```javascript
const iframe = document.getElementById("agent-iframe");
iframe.src = `https://us01-zcb.zoom.us/sdkapi/zcb/frame-templates/desk?access_token=${token}`;
```